**`$client->beta->sessions->resources->add()` and its `type` argument in PHP**

`$client->beta->sessions->resources->add()` accepts only a string for `type` in the PHP SDK for Claude API version `2026-10-21`. The argument defaults to `'file'`, so a call can leave it out. `withType()` on classes with a required one-value `type` is likewise limited to the string, because the single-case enums are removed. None of this applies to requests written as PHP arrays: they stay as they were and must still include their `'type'` key.